**How Claude decides between calling a tool and answering**

*I'm a bit puzzled. My app gives Claude a weather tool, and it gets used for weather questions, but when someone says hello or asks for a poem, nothing is called. Is that a bug?*

That is the expected pattern in the Claude API when `tool_choice`, the parameter that governs tool calling, is `{"type": "auto"}`, its default. Claude reaches for a tool when two conditions hold together: the request matches what the tool's description says it can do, and the conversation context doesn't already contain the answer. For stable knowledge, creative work such as your poem, and conversational turns such as a greeting, Claude simply replies. It also has no reason to call the tool when the needed answer is already in context.